In the buyer-list skill of Anthropic's Investment Banking plugin (anthropics/financial-services), private-equity and financial buyers come in three types. Platform investors are sponsors looking for a new platform in the sector, screened by fund size, sector focus and deal size range. Add-on buyers are sponsors with an existing portfolio company that could acquire the target as a bolt-on, and the skill identifies that specific portfolio company and the synergy rationale. Growth equity applies to earlier-stage or high-growth targets, with minority versus majority preference noted.